Each month a school counselor reviews attendance records, and she wonders which pieces of that chore AI could take on and which she should keep for herself. The Claude Academy course AI Fluency for K-12 Educators calls this decision Delegation: deciding upfront what is worth handing to AI. It covers the right task, the right tool and the right data to bring to AI, along with what stays with the educator. Sorting data work into parts that are safe to hand to AI and parts that must stay with the teacher is the course's own example of Delegation. The counselor makes that split before she opens any tool. The course also says to use only district-approved tools for anything with student information, which shapes her choice of tool.